**Seeing long tool calls while Claude writes them**

Progress on lengthy file writes, edits and commands became visible during writing for Claude Code users on Microsoft Foundry on January 6, 2027, in version 2.1.361. That release also let long tool calls on the Claude API stream in setups where feature flags don't load, telemetry being off as one example. One variable disables both behaviors when set to `0`: `CLAUDE_CODE_ENABLE_FINE_GRAINED_TOOL_STREAMING`.